Tomás exports the list of employees who asked for a popular connector at his Claude Enterprise company and gets exactly 20 rows. He knows far more people asked.

He is seeing the first page. List Connector Request Requesters, an endpoint of the beta Connectors API, is paginated, and its `limit` query parameter defaults to 20. The value can be set from 1 to 100. Each response includes `next_page`, which is a string or null. That string is an opaque cursor, a token meant to be passed back as the `page` parameter on the following request:

```
GET /v1/organizations/connector_requests/{directory_connector_id}/requesters?limit=100&page={next_page}
```

Tomás sets `limit=100` and repeats the call with each new cursor for as long as a response supplies one. Every one of these calls needs the header `anthropic-beta: ce-connectors-2026-09-16`. Organizations with HIPAA readiness enabled cannot call the Connectors API.